**Claude Desktop's configuration re-check with Claude for Government**

Claude Desktop, once connected to Claude for Government, re-checks the service for configuration changes on two triggers. One is a timer that fires about every 10 minutes, and the other is each launch of the app. The timer is slower on Claude Desktop versions earlier than 1.46388.1, where it fires about every 30 minutes. Because of these checks, administrators do not push portal changes to devices.